A learner who specifies a visual style, a set of interactions and the educational content for an anatomy study tool gets back a working app from Claude. In the anatomy explorer use case from Claude Academy, that app is a fully functional React application reflecting those specifications. Claude presents it as an artifact, a standalone interactive output shown next to the chat, so it is ready to use right away in the artifact viewer.